**Q: Could you show me what a basic agent memory store looks like in Terraform? I've never written one with Anthropic's provider.**

The example usage for `anthropic_beta_memory_store` in the Anthropic Terraform provider sets just two arguments, `name` and `description`:

```terraform
resource "anthropic_beta_memory_store" "example_beta_memory_store" {
  name        = "team-runbooks"
  description = "Runbooks the agent reads before acting and extends with what it learns."
}
```

Both values are samples, so replace them with your own. This block declares a memory store, a named container for agent memories that is scoped to a workspace. Of the two arguments, only `name` is required. The `description` is optional and is included in the agent's system prompt when the store is attached to a session.